**Glossary of Preserved-Thinking Tooling and Betas**

The entries below apply to Claude API models with preserved thinking, among them Claude Fable 5.2, Claude Mythos 5.2 and Claude Haiku 5.5.

**Preserved thinking.** A check that each replayed `thinking` block's `signature` still matches the system prompt, tools and earlier messages that produced it.

**Append-only.** A way of making a change by adding to the conversation, leaving everything already sent intact.

**`prefix_diff.py`.** A migration script that takes consecutive request bodies, compares the parts the check compares, and describes any difference in the API's own vocabulary. Its `--scan` option greps a repository for the usual culprits.

**`drop_block_probe.py`.** The companion script. It replays a captured conversation with the controls turned on and logs which blocks the API dropped and for what reason, both per turn and per conversation.

**`--self-test`.** A probe option that uses three requests to prove the check is running. A non-zero exit status means it is not.

**Script requirements.** Both scripts are Python 3 with no dependencies. Credentials are needed only by the probe's live modes, and neither script prints them.

**`compact-2026-09-04`.** The beta for on-demand compaction. Under it, keep-tail compaction and background compaction become append-only as far as the check is concerned.

**Background compaction.** A pattern in which a second request writes a summary while the session continues, after which the summary is swapped in. Without the compaction beta it is a recurring break.

**`inline-tools-2026-09-15`.** The beta that lets a `tool_addition` carry a fresh definition for a tool name already in use. No other append-only way exists to change a tool's description or schema mid-conversation.